Even a mutual NDA puts the company on one side, and two things settle which: whose paper the agreement is on and which way the evaluation is running. A vendor or partner assessing the company's product makes it sales-side; the company assessing theirs makes it purchasing-side. Context usually makes the answer clear, and where it doesn't, Claude is instructed to ask the user. This determination comes before the playbook is applied in `nda-review`, a skill of the commercial-legal plugin in Anthropic's claude-for-legal repository.